**Which ID do I pass for an AWS bucket on Claude Platform on AWS?**

*We use Claude Platform on AWS, and I've been hunting for an `estrg_` ID for our External Storage so I can fetch it. I thought every External Storage had one. What am I missing?*

Through Claude Platform on AWS, an External Storage (a bucket in your own cloud account that Anthropic writes inference data to) whose `provider_config.type` is `aws` uses its bucket ARN as its ID:

```
arn:<partition>:s3:::<bucket_name>
```

Here `<partition>` is the partition of the region the bucket is in, and `<bucket_name>` is the bucket's name. Pass that ARN as `external_storage_id` to the beta endpoint `GET /v1/organizations/external_storage/{external_storage_id}`. Outside that case, External Storage IDs start with `estrg_`.